# Questions and answers: MCP's SDK plans

These answers describe "Improved SDK Developer Experience", a priority area in the Model Context Protocol (MCP) roadmap last updated 2026-11-16. The roadmap states current thinking rather than firm commitments.

**How are MCP's SDKs maintained?**
They are maintained by hand, and so are the reference servers and quickstarts. The maintainers say that this works.

**What do the maintainers want to change?**
They believe that the specification, together with a human-reviewed conformance test suite, can be the source of truth from which more of these artifacts are derived. SDKs and examples would then be regenerated and revalidated as part of every release rather than repaired after it.

**How will that belief be tested?**
The SDK Working Group plans a generated-artifacts experiment. It would generate a candidate Tier 1 SDK and its companion quickstart examples from the specification, then validate both against the conformance test suite. The group would publish its findings with a recommendation for the next cycle, including which layers should be deterministic codegen and which should be model-assisted.

**What is the extension contract?**
It is the area's other deliverable, planned by the SDK Working Group with the Core Maintainers. It would cover five things:

1. Which role an extension binds (host, client, server or agent), and what each role does when the capability is declared.
2. What SDKs must support natively.
3. How extensions are packaged.
4. Capability additions, handled as versioned changes to the extension.
5. Auth, treated as its own area.

**Who is responsible for the area?**
The Core Maintainers are Den Delimarsky and David Soria Parra.